**`discovery_base` and `ca_cert_pem` in discovery mode**

A `jwks` object of type `discovery` on a Claude API federation issuer obtains signing keys through the issuer's OIDC discovery document and accepts two optional fields. `discovery_base` is set when the discovery URL differs from `issuer_url`. `ca_cert_pem` is a custom certificate authority in PEM format, up to 8192 characters, used for TLS verification of the JWKS fetch. The values below are placeholders.

```json
"jwks": {
  "type": "discovery",
  "discovery_base": "<discovery URL>",
  "ca_cert_pem": "<PEM-encoded CA>"
}
```